**Can Claude fix a wrong note, or only add new ones?**

*I had the impression that the Claude API memory tool is append-only, so a bad note stays forever. True?*

No. On Claude 4 and later models, the memory tool covers four kinds of file operation in the memory directory: create, read, update, and delete. A wrong note can therefore be revised or removed.

Claude never touches the storage itself, though. The memory tool is client-side, which means Claude sends a request for an operation and your application carries it out. An update or a deletion takes effect when your handler, the code you write for each memory command, runs it against your storage. The handler then reports the outcome to Claude in a `tool_result` block.